A radio station's playlist scheduler is audited by Claude workers whose tool requests are routed through a Python dictionary of handlers. The developer worries that a name missing from the dictionary would raise `KeyError` and lose that worker's progress.

Claude Platform's orchestration mode example covers this with a catch-all branch. Its subagents are offered `bash` and `report_findings`; any other name gets an error reply:

```python
case _:
    output, is_error = f"unknown tool: {block.name}", True
```

That output is packaged like every other tool answer:

```python
tool_results.append(
    {
        "type": "tool_result",
        "tool_use_id": block.id,
        "content": output,
        "is_error": is_error,
    }
)
```

The stray `tool_use` block therefore still has a matching `tool_result`, reading "unknown tool: " plus the name, with `is_error` true. No exception is raised, and the loop carries on.